The stage manager at a touring theater company asked for a cue-sheet plugin, and the developer wants it to land in the lightest review tier. It holds three skills, two commands and one agent.

In the Plugins API (Claude Enterprise organizations only), that tier matches `reach: contained`. The `reach` field summarizes how far a plugin version extends on members' machines and beyond, and `contained` is defined by exclusion: the version is neither `remote` nor `privileged`. Typically that is a plugin holding only skills, commands and agents, with no file that meets a privileged condition.

So the developer leaves out MCP servers and CLIs, which mean `remote`, and checks for privileged conditions such as hooks, monitors, or shell-command syntax in a skill or command. Doubt counts against the version. If the server cannot rule out a privileged condition, a version that is not `remote` is reported as `privileged`.